# How to give an MCP server's tools to Claude in Kotlin

These steps make the tools of a Model Context Protocol (MCP) server available to `claude-haiku-5-5` from a Kotlin client. They use the MCP Kotlin SDK, whose latest stable release supports protocol version 2025-11-25, together with the Anthropic Java SDK. A server that accepts only protocol version 2026-07-28 cannot be reached by this client. In the code, `mcp` is a connected MCP `Client` and `anthropic` is the Anthropic client.

**Step 1. Add a JSON converter.** A tool's schema properties arrive as a kotlinx.serialization `JsonObject`, and the Anthropic builder is given a `JsonValue`. Jackson does the conversion:

```kotlin
private fun JsonObject.toJsonValue(): JsonValue {
    val mapper = ObjectMapper()
    val node = mapper.readTree(this.toString())
    return JsonValue.fromJsonNode(node)
}
```

**Step 2. List the tools and wrap each one.** Call `mcp.listTools()` and turn every entry into a `ToolUnion`:

```kotlin
tools = mcp.listTools().tools.map { tool ->
    ToolUnion.ofTool(
        Tool.builder()
            .name(tool.name)
            .description(tool.description ?: "")
            .inputSchema(
                Tool.InputSchema.builder()
                    .type(JsonValue.from(tool.inputSchema.type))
                    .properties(tool.inputSchema.properties?.toJsonValue() ?: EmptyJsonObject.toJsonValue())
                    .putAdditionalProperty("required", JsonValue.from(tool.inputSchema.required))
                    .build(),
            )
            .build(),
    )
}
```

If a tool declares no properties, the fallback supplies an empty JSON object. The list of required arguments is attached with `putAdditionalProperty("required", ...)`.

**Step 3. Send the tools with the query.** Start `messages` as a mutable list containing one `MessageParam` whose role is `MessageParam.Role.USER` and whose content is the query. With `MODEL` set to `"claude-haiku-5-5"` and `MAX_TOKENS` to `10_000L`, make the request:

```kotlin
anthropic.messages().create(
    MessageCreateParams.builder()
        .model(MODEL)
        .maxTokens(MAX_TOKENS)
        .messages(messages)
        .tools(tools)
        .build(),
)
```

**Step 4. Keep the tools on later requests.** After each round of tool results has been added to `messages`, repeat this exact call, still passing `.tools(tools)`.